Required consents can come to light as diligence progresses, so a list built at the start of a deal has to change along the way. In the Corporate Counsel Plugin from Anthropic's claude-for-legal repository, the purchase agreement supplies the starting content, and the list then refreshes itself whenever diligence reveals a consent that is needed. This self-updating M&A skill is closing-checklist, invoked as `/corporate-legal:closing-checklist`.